**How does Claude learn what my Java fields mean?**

*New to this. My tool input class has a field called `unit`, which is vague. Where do I write the explanation so that Claude sees it?*

Annotate the field. With the beta tool runner in the Claude Java SDK, a tool's input class is the class whose fields are the tool's parameters, and its descriptions come from two Jackson annotations. `@JsonPropertyDescription` goes on each public field and explains that parameter. `@JsonClassDescription` goes on the class itself and explains the tool as a whole.

```java
import com.fasterxml.jackson.annotation.JsonClassDescription;
import com.fasterxml.jackson.annotation.JsonPropertyDescription;

@JsonClassDescription("Get the current weather in a given location")
static class GetWeather {
    @JsonPropertyDescription("The city and state, e.g. San Francisco, CA")
    public String location;

    @JsonPropertyDescription("Temperature unit, either 'celsius' or 'fahrenheit'")
    public String unit;
}
```